Both files of an Anthropic profile, the config file and the credentials file, carry `version` at the top level. A profile is a named configuration read by the Claude SDK and the `ant` CLI. The value is a string shaped as `major.minor`, and the SDK fills it in automatically:

```json
"version": "1.0"
```

In a config authored by hand, the field may be absent, in which case the SDK treats the file as the current version.